`tool_results_message`, in the Ruby caching pattern for the Claude SDK's beta tool runner, holds the last entry of `runner.params[:messages]`. If it exists, has the `:user` role and carries array content, every `:tool_result` block in it gets an ephemeral `cache_control` for prompt caching. The loop stops when `runner.next_message` gives nothing or the stop reason is not `:tool_use`.

```ruby
loop do
  message = runner.next_message
  break unless message

  tool_results_message = runner.params[:messages].last
  if tool_results_message && tool_results_message[:role] == :user && tool_results_message[:content].is_a?(Array)
    tool_results_message[:content].each do |block|
      if block[:type] == :tool_result
        block[:cache_control] = {type: "ephemeral"}
      end
    end
  end

  break if message.stop_reason != :tool_use
end
```